**Where `headersHelper` belongs for a plugin server**

`headersHelper` is the field for an MCP server that takes its token from a script. When that server is a plugin's remote MCP server in Claude Desktop on 3P (third-party), set the field on a replacement `managedMcpServers` entry rather than in the plugin's `.mcp.json`. The replacement entry also needs a `transport` and the plugin server's `url`, and the app uses it in place of the plugin's server.